**Q: So hookify's debug-code example is only a reminder, and Claude can still make the edit?**

Yes. The example rule `warn-debug-code`, from the README of Anthropic's hookify plugin, warns but allows:

```markdown
---
name: warn-debug-code
enabled: true
event: file
pattern: console\.log\(|debugger;|print\(
action: warn
---

🐛 **Debug code detected**

Remember to remove debugging statements before committing.
```

With `event: file`, the rule triggers on the Edit, Write and MultiEdit tools, and its pattern matches `console.log(`, `debugger;` or `print(`. Since the action is `warn`, Claude sees the reminder to remove debugging statements before committing but can still proceed. The other action value, `block`, is the one that prevents an operation from executing.